An expiry timestamp in `expires_at`, a `reverts_to` object such as `{"amount": "50000", "type": "amount"}` and a `spend_limit_increase_request_id` are grouped together in the Claude API's example of a retrieved spend limit increase request. The object that groups them is `auto_raise`, found at `spend_summary.auto_raise` in the example 200 response of the beta Get Spend Limit Increase Request endpoint.